**One policy for mandatory sandboxing, allowed hosts and denied credentials**

Suppose an administrator wants Claude Code to sandbox Bash commands, reach only two approved hosts, and keep `~/.aws/credentials`, `~/.ssh` and `GITHUB_TOKEN` away from sandboxed commands. The JSON below does all three once the placeholder hosts and credential entries are swapped for the organization's own. Some tools and commands still run unsandboxed under it. It is delivered as managed settings, here in a file named `managed-settings.json`.

```json
{
  "sandbox": {
    "enabled": true,
    "failIfUnavailable": true,
    "allowUnsandboxedCommands": false,
    "autoAllowBashIfSandboxed": false,
    "enableWeakerNestedSandbox": false,
    "enableWeakerNetworkIsolation": false,
    "allowAppleEvents": false,
    "allowNestedUserNamespaces": false,
    "allowNewRepositories": false,
    "filesystem": { "disabled": false },
    "network": {
      "allowManagedDomainsOnly": true,
      "allowedDomains": ["git.example.com", "packages.example.com"],
      "allowAllUnixSockets": false,
      "allowLocalBinding": false
    },
    "credentials": {
      "files": [
        { "path": "~/.aws/credentials", "mode": "deny" },
        { "path": "~/.ssh", "mode": "deny" }
      ],
      "envVars": [{ "name": "GITHUB_TOKEN", "mode": "deny" }]
    }
  }
}
```